**Q:** I had the Claude Science desktop app on my office workstation and on my home laptop. Can I migrate everything in one go, ideally from my phone on the commute?

**A:** No to both. The standalone Claude Science app saved work on each machine where you used it, so you repeat the move steps on each computer, and app work can't be added from a phone.

On the workstation, quit the app if it's open (closing the window isn't enough), open claude.ai/move-claude-science, choose the **orgs** folder inside your Claude Science folder, and pick the projects to add. Then do the same on the laptop. On Team and Enterprise, your admin may need to allow adding work first.